# Choosing a version format for the MCP Registry

A Model Context Protocol (MCP) server published to the MCP Registry (currently in preview) carries a version string in `server.json`. The registry recommends semantic versioning, as defined at semver.org, and supports any other format apart from version ranges. The candidates fall into four levels.

**Numbered releases: the first choice.** A plain semantic version such as `1.0.0` has the strongest recommendation. Semantic prereleases, which add a suffix after a hyphen, share that standing: `2.1.3-alpha`, `1.0.0-beta.1` and `3.0.0-rc.2` are all examples.

**Dates that are also semantic versions: recommended.** A team that names releases by calendar date can write `2025.11.25` or `2025.6.18`. Both count as semantic dates.

**Other dates and prefixes: permitted only.** The strings `2025.06.18` and `2025-06-18` are non-semantic dates, which the registry allows without recommending them. A prefixed version such as `v1.0` has the same status.

**Ranges: never.** To prevent errors, the registry prohibits any string that appears to describe several versions at once.

| Pattern | Prohibited examples |
| - | - |
| Caret or tilde | `^1.2.3`, `~1.2.3` |
| Comparison | `>=1.2.3`, `<=1.2.3`, `>1.2.3`, `<1.2.3` |
| Wildcard | `1.x`, `1.2.*` |
| Span or alternative | `1 - 2`, `1.2 \|\| 1.3` |

One pair of dates needs particular care. `2025.6.18` and `2025.06.18` differ by a single zero, yet the first is a semantic date and the second is not, and both carry a caution. Check which spelling a release script produces before settling on dated versions.